**There's no `.stream(true)` on my builder. How does streaming work in Rust?**

*I assumed it'd be a flag on the parameters for the Anthropic Rust SDK.*

Streaming has its own method. Pass the same parameters to `client.messages().create_stream(params)`, which returns events as they arrive. Each `stream.try_next().await?` yields the next event until the stream ends. To get at the words, call `event.text_delta()`, which returns an `Option` holding that event's text:

```rust
let mut stream = client.messages().create_stream(params).accumulate().await?;
while let Some(event) = stream.try_next().await? {
    if let Some(text) = event.text_delta() {
        print!("{text}");
    }
}
```

The `accumulate()` call in this example makes the stream also build the full message, which `stream.final_message().await?` returns afterward. The SDK is in beta, so pre-1.0 minor releases can include breaking changes.